**Q: I've always understood that Claude runs at `high` effort unless told otherwise. Still true?**

Not for every model. In the Messages API, four models default to `medium` effort: Claude Opus 5.6, Claude Opus 5.5, Claude Sonnet 5.6 and Claude Haiku 5.5. All remaining models that support the effort parameter default to `high`. So a request to Claude Opus 5.6 without `output_config.effort` runs at `medium`, whereas one to Claude Opus 5 runs at `high`. Passing a model's default explicitly changes nothing: the behavior is exactly what you would get by leaving the parameter out.